Getting prompt caching running on Claude Platform takes little work, and there are two short paths. If you would rather not position cache breakpoints yourself, the platform can put them in for you; that feature is called automatic caching. If you prefer to have caching written into code you already have, open Claude Code and send one prompt to its bundled Claude API skill:

```text
/claude-api add prompt caching to this integration
```